**`BetaSelfHostedWorkQueueStats`**

`BetaSelfHostedWorkQueueStats` is the object returned by the Claude API's beta Get Queue Statistics endpoint, `GET /v1/environments/{environment_id}/work/stats`. It holds statistics about the work queue for an environment in five fields: `type`, `depth`, `oldest_queued_at`, `pending` and `workers_polling`. The `type` field has the value `"work_queue_stats"`. A 200 response has this shape, with a placeholder string standing in for the timestamp:

```json
{
  "depth": 0,
  "oldest_queued_at": "oldest_queued_at",
  "pending": 0,
  "type": "work_queue_stats",
  "workers_polling": 0
}
```